A biomedical engineer who invented a surgical tool has a tight budget. After Claude helps him produce a detailed study draft, he considers planning the trial alone to save on outside fees.

The clinical-trial-protocol skill in Anthropic's `anthropics/healthcare` repository, which generated his draft, advises against going alone. Its disclaimer carries the heading "PROFESSIONAL CONSULTATION STRONGLY RECOMMENDED" and gives the reason: clinical trial protocols are "complex, high-stakes documents requiring expertise across multiple disciplines." The skill names three kinds of professionals to consult, namely clinical trial experts, biostatisticians and regulatory affairs specialists. It calls that consultation essential and places it before proceeding with clinical study planning. For the engineer, this means bringing those three kinds of specialist in before he moves ahead with planning the study.